Suppose a spreadsheet export sits on your machine and an agent should work with it in a Managed Agents session. The first move is an upload, which yields the file ID that mounting depends on. In Java, wrap the file's `Path` in `FileUploadParams` (imported from `com.anthropic.models.beta.files`), pass that to `client.beta().files().upload(...)` in the Anthropic SDK's beta namespace, and keep the value of `file.id()` for the session.

```java
var dataCsv = Path.of("data.csv");

var file = client.beta().files().upload(FileUploadParams.builder()
    .file(dataCsv)
    .build());
String fileId = file.id();
```